# Design note: scheduling renewals for a self-hosted Claude Managed Agents cluster

**Context.** Our self-hosted Claude Managed Agents install runs on Kubernetes from the `cma-server` and `cma-sandboxes` Helm charts. The dispatcher, which polls the server and assigns each session a sandbox pod, has an environment key created by the charts and a certificate. The key is valid for 365 days and the certificate for 825 days, and both have to be renewed ahead of expiry.

**Decision.** We keep two separate calendar entries, because the lifetimes and procedures differ.

**Entry one: the environment key.** The date comes from the cluster:

```bash
kubectl -n cma describe secret cma-environment
```

We schedule the task within the 60 days before the expiry shown there. The person on duty opens the top directory of the installed release's archive and runs both commands at least once in that period:

```bash
helm upgrade cma-server kubernetes/server/chart --namespace cma-server -f cma-server-values.yaml --wait
kubectl -n cma rollout restart deployment/cma-dispatcher
```

The restart is part of the task, because it makes the dispatcher read the key that the upgrade stored.

**Entry two: the dispatcher's certificate.** This task reuses the install step "Create the sandboxes' namespace and certificate." The operator repeats that step's `openssl` command along with the two `kubectl` commands after it, and finishes with `kubectl -n cma rollout restart deployment/cma-dispatcher`.

**Consequences.** We keep the installed release's archive and `cma-server-values.yaml` where the on-call operator can reach them, since the key renewal uses both. Each task ends in a dispatcher restart.